**Code review: request builder for an agent on Opus 5.5**

This pull request changes how our harness assembles Claude API requests for Opus 5.5, a model with preserved thinking. On such models, the `signature` on a `thinking` block records the producing model plus the conversation behind it: the top-level `system` prompt, the set of `tools`, and all earlier messages. I reviewed each change against those three parts.

**1. System prompt rendered on every request: changes requested.** When the rendered text differs from what we sent before, the `system` part no longer matches the signatures of existing blocks.

**2. Tools added when a plugin connects: changes requested.** The tool set is part of the same record. Growing the list mid-conversation breaks the earlier thinking.

**3. Per-turn reminder: changes requested.** The code injects a reminder into the current turn and strips it when building the next request. The model's thinking was produced with that reminder present, so removing it is an edit to an earlier turn, even though nobody set out to rewrite history.

**4. Conversion through our own message types: changes requested.** Messages are stored as internal objects and rebuilt before sending. If that round trip is lossy, the rebuilt history differs from the original, which is another indirect edit.

**5. Client compaction removed in favor of the API's threshold compaction: approved.** The check looks at the conversation as we sent it. Server-side threshold compaction and context editing never count as edits, while the compaction our client used to perform did.

After items 1 through 4 are fixed, the builder should only append to what it has already sent.